To track how much each customer consumes, a résumé-editing service counts the words in every prompt and reply, then multiplies by a guessed ratio to estimate tokens. The developer would prefer real figures in the logs.

The Anthropic TypeScript SDK already returns them. Each response has a `usage` property with the exact token usage of that request:

```typescript
const client = new Anthropic();

const message = await client.messages.create({
  max_tokens: 1024,
  messages: [{ role: "user", content: "Hello, Claude" }],
  model: "claude-opus-5-6"
});
console.log(message.usage);
// { input_tokens: 25, output_tokens: 13 }
```

The object in the comment is an example, reporting 25 input tokens and 13 output tokens. The résumé service can delete its word counter and store `message.usage.input_tokens` and `message.usage.output_tokens` beside the customer record after each call.